# Decision guide: which control stops which kind of Claude Code session

Administrators of Claude Desktop have several controls over where Claude Code runs, and each covers different ground. The managed settings keys below belong to Claude Code's managed settings, and the guidance is for users who sign in to Desktop with a Claude account.

**You want Desktop to stop running Claude Code on users' own computers.** These are local sessions. Set `disableDesktopLocalSessions` to `true`, as a JSON Boolean. Desktop must be v1.37937.0 or later. An SSH connection that points back at the user's computer is refused as well.

**You want to stop the Claude Code CLI on those computers.** That key won't do it. A user can still run the CLI on their own machine while `disableDesktopLocalSessions` is on.

**You want to affect Cowork.** The key applies to neither Cowork sessions nor Cowork scheduled tasks.

**You want cloud sessions off.** Use the **Cloud sessions** setting under Admin console controls, because `disableDesktopLocalSessions` leaves cloud sessions alone.

**You want one finished SSH session to end on its remote machine.** The session's Claude Code process continues after the task completes. Have the user archive the session while Desktop is connected to that machine.

**You want to retire a remote machine.** Remove it from `sshHostAllowlist`, the key that lists approved SSH hosts. Claude Desktop v3.6556.0 or later then tries to end the user's sessions on it, provided that Desktop is still connected to the machine at the moment it reads the new list. Reading a change can take half an hour or more. For sessions that keep running, end any processes left on the machine.